A product engineer builds an internal playground with a dropdown for how Claude reasons on a request. She keeps the list of options for each model in a hand-edited file, and it keeps falling out of date.

Model capabilities in the Anthropic C# SDK list thinking types, so the dropdown can be filled from them, provided the SDK version is recent enough. The SDK added the `between_tools` thinking type itself in version 12.51.0 (2026-09-28). The thinking types listed in model capabilities were extended separately: they gained `disabled` in version 12.54.0 (2026-10-07) and `between_tools` in version 12.58.0 (2026-10-15). The gap matters for her upgrade. Version 12.51.0 has the `between_tools` type, but 12.58.0 is the first release whose model capabilities cover both values.